**How much engineering work should I budget for pointing existing Claude Fable 5 threads at Claude Fable 5.1?**

For the stored reasoning, none. Claude Fable 5.1 reads thinking blocks produced by Claude Fable 5, by Claude Opus 5 and by certain other earlier models, so you change the `model` field and replay the history as it stands. The blocks are kept and `input_transformations` comes back as `[]`.

Do budget for tokens. Because the older thinking blocks are fed to Claude Fable 5.1, they count toward the request's input tokens.

Keep in mind that the new turns follow Claude Fable 5.1's rules. Thinking blocks that it produces after the upgrade are subject to the prefix check, which verifies that the conversation before them is unchanged.